A colleague told Anika, a wedding photographer, to switch Claude to manual approval before letting it reply to clients from her Google inbox. She has searched her conversation and can't find that control anywhere.

Her message box shows **Chat** and **Cowork**, and she started the conversation in **Chat**. In that layout, a conversation started in **Chat** doesn't have **Permission mode**, the setting that holds **Manual** and **Auto**. Claude follows the Gmail connector's **Tool permissions** there instead.

To control approvals, Anika goes to claude.ai/customize/connectors/yours, selects **Gmail**, and finds **Tool permissions**. Tools that make changes start at **Needs approval**. If she earlier set one to **Always allow**, Claude can use it without asking until she selects **Needs approval** again. **Blocked** turns a tool off.